In Anthropic's Claude for Manufacturing plugin, the `daily-production-report` skill shows OEE with its three components (availability, performance and quality) kept separate. The skill notes that availability can exceed 100% when a machine ran unscheduled overtime. Its instruction to Claude for that case is short: "Report it; do not clamp it." The morning report therefore carries the figure above 100% as computed.